**We haven't agreed yet on who should get the alerts. Can I deploy our self-hosted Claude Managed Agents server with the SMTP host and sender filled in, then add people next week?**

No, the server wouldn't start. Once any `mail` setting other than the password is present, it needs all three required ones: `mail.host` (the SMTP server), `mail.from` (the sender address) and `mail.recipients` (the addresses that get every alert). None of them has a default to fall back on.

Either hold back the whole `mail` block until the team decides, or list one address now and extend it later:

```yaml
mail:
  host: smtp.example.com
  from: cma-server@example.com
  recipients:
    - oncall@example.com
```

Email has to be set up before you turn on risk detection, the feature that sends these alerts.